**Q: Saved a custom connector in Claude Tag. How do I test it?**

Open a new thread in a channel where the connector applies and ask Claude to make a small read against the API, using your own host and path:

```text
@Claude can you reach api.example.com? Try a GET on /health.
```

Then check the service's own audit log to confirm that the call landed under your service account, the dedicated account whose credential the custom connector holds. Use a fresh thread for the test, since new threads in Claude Tag pick up the connector on their own.